An operator who serves one Claude Enterprise MCP tunnel from two clusters, and expects to replace a certificate authority (CA) later, needs to leave space for the new CA. Space is tight, because a tunnel holds two CAs at most. If both clusters install the tunnel stack with a setup token, each adds a CA and nothing is left for the replacement. The recommended approach for several clusters is to bring your own CA and share it between them, so that together they account for only one of the two.